**Measuring the value of AI in human-agent teams**

A human-agent team is a group in which people and AI agents pass work back and forth: agents draft, summarize, monitor and prepare, and people review, decide and redirect. Anthropic's article "Turning conversation into knowledge: how Slack builds human-agent teams," based on a conversation with Slack Chief Product Officer Jaime DeLanghe, takes up the question of how an organization can tell whether such teams are paying off.

Its first recommendation concerns usage metrics, the counts of activity such as token usage. The article says to treat them as a pulse check and not as proof of value. Activity reveals that adoption is happening, but it does not reveal that adoption is working. DeLanghe met a similar problem in her early days at Slack, when she doubted that more messages meant people were getting more out of the product.

The second recommendation follows from the limits of the first: be ready to use your own judgment. According to the article, there is no clean way to prove that how people use these tools leads to better business results. DeLanghe said that connecting the two still takes "a lot of leaps of faith," and the article adds that no dashboard or usage stat will supply the proof.

DeLanghe's larger goal also reaches past volume of activity. Her biggest piece of advice for organizations trying to implement human-agent teams was to reimagine every workflow. "We're going to have to figure out how to change the ways that we're working, not just do more of the same kind of work faster," she said. "And that is going to be a team sport."